**Q: The plugin is already loaded from my claude.ai account, so why does Claude Code claim the dependency isn't installed? The error mentions "@synced".**

You're seeing `"<name>@synced" is loaded from your claude.ai account but meets a marketplace dependency only for other claude.ai plugins` inside the `is not installed` message. The dependency names a marketplace, and although a plugin of the same name loads from your claude.ai account, the plugin declaring the dependency doesn't load from claude.ai. The claude.ai copy therefore doesn't count for it.

Install the dependency from its marketplace in your shell:

```shell
claude plugin install <dep>@<marketplace>
```

After that, Claude Code loads the marketplace copy instead of the claude.ai one.